Marta, a developer at a property management firm, has a folder of sublease agreements and wants staff to ask which contract covers a given tenant. Her script re-reads every contract for each question.

The Claude Cookbook guide "Summarization with Claude" (published August 7, 2024) offers Summary Indexed Documents, a form of retrieval-augmented generation (RAG) that ranks whole documents by their summaries. Its Python class `LegalSummaryIndexedDocuments` works in four steps: store the documents, summarize each one, score the summaries against a query, and answer from the top-ranked document.

```python
lsid = LegalSummaryIndexedDocuments(client=client)  # client: the Claude client
lsid.add_document("doc1", document1)
lsid.generate_summaries()
ranked_results = lsid.rank_documents(legal_query)
top_doc_id = ranked_results[0][0]
relevant_clauses = lsid.extract_relevant_clauses(top_doc_id, legal_query)
```

Marta should call `generate_summaries()` at ingestion, when contracts enter the index, so that each question only triggers ranking and clause extraction.